**Removing a file from the command line (Claude API)**

With a file ID and an Anthropic API key at hand, one shell command removes a file through the Claude API. The ID goes at the end of the URL, and the key follows `Bearer` in the `Authorization` header:

```bash
curl https://api.anthropic.com/v1/files/$FILE_ID -X DELETE -H 'anthropic-version: 2026-10-21' -H "Authorization: Bearer $ANTHROPIC_API_KEY"
```

This curl request, sent with version `2026-10-21`, invokes the endpoint that the beta API reference names Delete File.